**The 30-day limit on `updated_at.gte` and `updated_at.gt`**

`updated_at.gte` and `updated_at.gt` set the lower time bound when polling Claude Enterprise remote sessions with `order_by=updated_at` on the Claude Compliance API endpoint `GET /v1/compliance/apps/sessions/remote`. On the first page of a poll, whichever one you use must fall within the last 30 days. If polling has paused for longer than that, do one full listing of all sessions in the default order, and then go back to polling.